Seeing a group listed as a recipient of a member's plugin does not prove that the group can use it. Access through sharing depends on the organization having that kind of sharing turned on in claude.ai. An administrator of a Claude Enterprise organization can read these records through the Plugins API but cannot edit them there. The records are called plugin shares, and only member-owned plugins have them.